The `launch-review` skill in the product-legal plugin of Anthropic's claude-for-legal repository does not retroactively calibrate. It checks findings against a risk calibration table, which records what blocks a launch and what is only FYI at a given company. If a launch later turns out fine, or badly, in a way that should change that table, a human makes the update in this file:

```
~/.claude/plugins/config/claude-for-legal/product-legal/CLAUDE.md
```